**Pitfall catalog: what an unset effort value hides on Claude Platform**

Effort is the parameter that decides how many tokens Claude spends on a response. It is optional, and a default fills the gap. Four problems follow from forgetting which default is in force.

**Pitfall 1: assuming a single default.** The Messages API has two. Claude Opus 5.6, Claude Opus 5.5, Claude Sonnet 5.6 and Claude Haiku 5.5 run at `medium` when nothing is set. All other effort-capable models run at `high`.

**Pitfall 2: assuming products agree.** Managed Agents also applies a default level when no value is present, but for some models it differs from the Messages API default. A prompt ported between the two products can end up at another level with no visible edit. Managed Agents accepts `effort` on the agent's model object or in a session's model override, so set it in one of those places.

**Pitfall 3: upgrading Opus and keeping old assumptions.** Claude Opus 5 and earlier Opus models default to `high`. Claude Opus 5.6 defaults one level lower. An explicit value does not remove the need to test either, since a level on Claude Opus 5.6 doesn't produce the same amount of thinking as on Claude Opus 5.5. Retest after the move.

**Pitfall 4: treating the default as the final answer.** For Claude Sonnet 5.6, described as the best combination of speed and intelligence, `medium` is a starting point. Write it out explicitly, then try the model's other levels (it supports all five) on your own tasks. When testing `low`, watch correctness, because Claude Sonnet 5.6 saves tokens at that level while checking its work less.